**What "not available" means in Claude Code**

A Claude Code command or flag that returns "not available" most likely points to something that the workspace admin has not turned on. Certain capabilities do not start out enabled, and organization policy can keep them disabled. The capabilities that are off by default in this way include voice, scheduled cloud jobs, remote control and sandboxing.